**Where do I look up version-specific steps for undoing a self-hosted Claude Managed Agents upgrade? I've been digging through the old release's archive and found nothing.**

Look in the new archive instead. Its `CHANGELOG.md` lists the extra work needed to go back from each release. Add that work to the two preparation steps that a redeploy and a restore share: preparing the old release's files and turning off idle cleanup.

For settings that you added since the upgrade, the documentation in the new archive gives each one's rollback steps. Some of them, such as TLS for the egress gateway, have to be undone while the new release still runs. Keep a record of everything you undo.